Your own retry is the way of falling back on Claude Platform that a developer writes by hand. The application detects that a model refused the request, sends the request to a second model, and keeps the conversation on that second model afterward. If the original request set `speed: "fast"`, delete `speed` to retry at standard speed. Leave it in only when you have fast mode on the second model, along with any beta that it needs.